**Readiness checklist: before connecting GitHub Actions to the Claude API**

Workload Identity Federation (WIF) lets a CI job reach the Claude API by trading one token for another. The workflow run asks GitHub's hosted issuer, `https://token.actions.githubusercontent.com`, for a signed identity token, exchanges it for a short-lived Anthropic access token, and makes its API calls with that access token. Work through this list before starting the setup.

**On the GitHub side**

- [ ] You can edit workflow files in the repository that will call Claude.
- [ ] You can grant the `id-token: write` permission there. GitHub hands out an identity token only when a job explicitly asks for one, so this permission has to be declared, either for the whole workflow or for the individual job:

```yaml
permissions:
  id-token: write
  contents: read
```

**On the Anthropic side**

- [ ] Your Claude Console access allows you to create three kinds of resource for your organization: service accounts, federation issuers and federation rules. The issuer registers GitHub as the origin of tokens, the rule decides which workflow runs may authenticate, and the service account is the rule's target.
- [ ] You have your Anthropic organization ID. It is shown on the Organization page of the Claude Console, at `platform.claude.com/settings/organization`.

**First step once every box is ticked**

Open the Workload identity page at `platform.claude.com/keys/workload-identity`, click **Connect workload**, and pick the **GitHub Actions** tile. The wizard takes you through registering the issuer, creating a service account and creating a federation rule. A team that would rather not use the wizard can send the same issuer and rule values to the Admin API.